`room-plan-composition-megascenes` is the skill included in the Interior Design AI plugin from the Claude marketplace. Its description reads: "Use when the person wants a finished top-down room plan: create the finished file with MegaScenes and give them its file link." The skill therefore directs Claude to do two things: produce the file with MegaScenes, then pass the link to that file to the person.